**Service account activity types in the Claude API compliance feed**

`platform_service_account_created`, `platform_service_account_updated` and `platform_service_account_archived` are activity types returned by `GET /v1/compliance/activities` in the Claude API. They record that a service account was created, updated or archived, respectively. All three include `service_account_id`, the tagged ID of the service account concerned, which takes a form such as "svac_...".